**Q: I've got the Zoom Phone profile itself sorted, but now I want a user's profile *settings*. What are those scopes called?**

They use the resource name `user_setting`. In the granular OAuth scopes reference shipped with the Zoom plugin in Anthropic's `knowledge-work-plugins` repository, the Get a user's profile settings endpoint lists `phone:read:user_setting`, and the Update a user's profile settings endpoint lists `phone:update:user_setting`. Both also come in `:admin` and `:master` versions, which gives six strings in total:

```
phone:read:user_setting
phone:read:user_setting:admin
phone:read:user_setting:master
phone:update:user_setting
phone:update:user_setting:admin
phone:update:user_setting:master
```

These are distinct from `phone:read:user` and `phone:update:user`, which the reference lists for the profile endpoints.